**Q: I went through the App Credentials page in Zoom Marketplace looking for a session name and a user name for my Video SDK app and found neither. Where are those supposed to come from?**

Both come from your own app at runtime. The Zoom plugin's Video SDK reference, in Anthropic's knowledge-work-plugins repository, labels `VIDEO_SDK_SESSION_NAME` and `VIDEO_SDK_USER_NAME` as Runtime values. `VIDEO_SDK_SESSION_NAME` is the session/topic identifier, and your app's workflow creates it. `VIDEO_SDK_USER_NAME` is the display name shown in the session, and it is taken from the app's user profile or context. App Credentials in Zoom Marketplace is the listed home only for `ZOOM_VIDEO_SDK_KEY` and `ZOOM_VIDEO_SDK_SECRET`.